Two settings deserve attention before launching a coding or agentic workload on Claude Opus 4.8. One is room to work: at the two highest effort levels, `xhigh` and `max`, thinking and acting across subagents and tool calls needs a generous max output token budget, with 64k tokens as an initial figure to adjust later. The other is effort itself, the parameter trading capability for speed and cost. For most such workloads the starting choice, and the best one, is `xhigh`.